Chatting with an AI means directing each step, and so the time savings last only as long as the person is present. That is the view of the Claude Academy course AI Fluency for Scientists (beta), whose answer is to delegate an entire workflow. Two results come from doing so in the course: a skill that has been tested and a weekly-reporting agent covering the learner's field. These lessons appear under the heading "Learn to work agentically."